**Four mistakes to catch when adding user profiles to a Go service on Google Cloud (Google managed)**

A Go backend calls Claude Models on Google Cloud (Google managed) and is gaining user profiles, the per-customer IDs that attribute requests to end customers. Check the change for these errors.

**Creating profiles in the wrong place.** For this platform, profiles are created in an organization on the Claude API. The alternative is an organization on Claude Platform on AWS. Requests to Claude continue to use Google Cloud credentials either way.

**Linking only one of several projects.** If both a staging project and a production project send IDs, both need a link to the organization that creates the profiles, and your Anthropic account team needs to hear which ones you linked. Companies offering zero data retention (ZDR) should check how to keep ZDR off a Google Cloud project before they link one for ineligible end customers.

**Putting the ID in the body.** This platform expects the `anthropic-user-profile-id` header. In Go, create the client with `vertex.WithGoogleAuth()` on the latest SDK version and pass the ID through the user profile argument, which makes the client send the header. Services in other languages use `AnthropicVertex`, or `AnthropicVertexClient` (C#), `VertexBackend` (Java), `Anthropic\Vertex\Client` (PHP), `Anthropic::VertexClient` (Ruby), or `vertex::Client` (Rust).

**Creating the profile just before the first prompt.** A handler that creates a profile and calls Claude in the next line leaves no time for propagation, which can last a minute or more on this platform. Move creation to customer sign-up and store the ID for later requests.